**I created Claude's TypeScript thread helper with only `model` and `max_tokens`. What am I signing up to handle myself?**

A helper for message threads (beta) built without `unsupportedRequestBehavior: "continue_unthreaded"` has these defaults:

- `thread_unsupported_request` reaches your code. The API refused to thread the request, and the helper doesn't fall back.
- `thread_fingerprint_mismatch` reaches your code. It is the 400 you get when a fixed field such as `model`, `tool_choice` or `thinking` differs from the thread's value.
- A conversation that the API can't store is replayed whole on every turn, so requests never shrink.

The helper does still replay once by itself on `thread_not_found`, `thread_already_continued` or `thread_continue_in_flight`. It is available in `@anthropic-ai/sdk` 1.2.0 or later.